**We acquired another company that has its own login system. Can a single Claude apps gateway accept developers from both?**

Only if both groups sign in through the same OIDC issuer. The Claude apps gateway, which authenticates Claude Code developers against your corporate identity provider, is not multi-tenant: each gateway supports exactly one OIDC issuer, and configuring multiple issuers on one gateway is unsupported.

With two issuers, run two separate gateway instances, one for each. Every instance is started from the `claude` binary with its YAML configuration file:

```bash
claude gateway --config gateway.yaml
```

The same rule scales up, so three issuers need three instances.